**Archiving a vault versus deleting it (Anthropic Python SDK, beta)**

To archive a vault, the request is a POST to /v1/vaults/{vault_id}/archive, and the response is a `BetaManagedAgentsVault`. To delete one, the request is a DELETE on /v1/vaults/{vault_id}, and the response has a different type, `BetaManagedAgentsDeletedVault`. Python code picks between the two by method name: the Anthropic Python SDK exposes the first as `client.beta.vaults.archive(vault_id)` and the second as `client.beta.vaults.delete(vault_id)`, both beta methods on the SDK client, `client`.

```python
client.beta.vaults.archive(vault_id)  # POST /v1/vaults/{vault_id}/archive
client.beta.vaults.delete(vault_id)   # DELETE /v1/vaults/{vault_id}
```